**In my workflow app, a reviewer approves or rejects a step, and I pass that verdict to the model as a system message following the tool results. Will that need edits for Claude Opus 5.6?**

Yes, one edit: add an introductory line. The Claude Opus 5.6 migration checklist for Messages API code calls for it whenever a system message placed after tool results carries a decision, as yours does, or a handoff note.

The model you run today makes no difference. The item is listed for all starting models, from Claude Opus 4.1 through Claude Opus 5.5, and for Claude Sonnet 5, 5.5 and 5.6. Make the change, then test it in a development environment before you switch production traffic.